Suppose two clusters serve the same Claude Enterprise MCP tunnel and only one is being retired. Because the other keeps serving the tunnel, the procedure to use is "remove one cluster or host". A suspected compromise also has its own path, "respond to a compromised MCP tunnel". Neither situation calls for the standard tunnel removal procedure, which stops every install and archives the tunnel permanently.